The expedite rule in StockPilot's reorder-policy skill, from Anthropic's `anthropics/cwc-workshops` repository, covers products that will run out before a new order arrives. Its condition is:

```
on_hand / avg_daily_sales < lead_time_days
```

The left side is days of cover, meaning current stock divided by average daily sales, and the right side is the supplier's lead time. When the condition holds, Claude is told to pick the supplier with the shortest lead time even if that supplier is not the cheapest, and to note "expedited" in the purchase order.